**Built-in default versus settings file when resuming a Manual session**

Where your starting permission mode comes from decides what happens to a Claude Code conversation that you left in Manual mode. If new sessions would get auto mode from the built-in default, resuming from the terminal doesn't move the conversation to auto, and it remains in Manual. A settings file changes the outcome: once its `defaultMode` takes effect, the resumed session opens in the mode that setting names.

The rule covers resumes without `-p` that use `claude --continue`, or `claude --resume` with a session ID or a uniquely matching name.